# Choosing Between the Raw Data Pipe and the Canvas API in the Zoom Video SDK for Windows

The `video-sdk/windows` skill, part of the partner-built Zoom plugin in anthropics/knowledge-work-plugins, describes two ways to render video with the Zoom Video SDK for Windows. With the Canvas API, the SDK draws video straight into a window handle that you supply. The Raw Data Pipe is the advanced alternative: your application receives raw YUV420 frames and does the rendering itself.

**Does your application need the frame data?** The skill names five cases where the Raw Data Pipe is the right choice:

- adding video filters or effects
- recording to custom formats
- computer vision processing
- custom compositing
- streaming to non-standard outputs

**Can it absorb the costs?** According to the skill, the Raw Data Pipe has four disadvantages. It is CPU intensive, and YUV conversion can cause frame drops. Manual rendering may show tearing or artifacts. There is more code to maintain. Performance is slower than with the Canvas API.

**Do you only need to see your own camera?** A video preview exists for self video only. It goes through the video helper, where `startVideo()` begins transmission and `startVideoCanvasPreview` draws the preview:

```cpp
IZoomVideoSDKVideoHelper* videoHelper = sdk->getVideoHelper();
videoHelper->startVideo();  // Start transmission

// For preview rendering
videoHelper->startVideoCanvasPreview(selfVideoHwnd, aspect, resolution);
```

**Do you only need to show other participants?** For remote users, the skill recommends the Canvas API.

An application that runs computer vision on a participant's frames therefore falls under the Raw Data Pipe and takes on the conversion work. An application that simply displays participants in windows matches none of the five cases and fits the Canvas API, which the skill recommends for most use cases.